If a KMS key or S3 bucket holding retained Claude data on Amazon Bedrock stops being reachable, a clock starts: after 24 hours without restored access, the end customers relying on that bucket and key can be cut off from the covered models. Fixing storage in time is one of a platform's standing duties. The others are following each end customer's approval status and using the newest eligibility list whenever a new customer joins Enterprise Frontier Safeguards (EFS).